The Delegation-Diligence loop is the pairing of 4D Framework competencies that the Claude Academy course "AI Fluency for pK–12 educators" applies to working ethically with AI. Learners use it to protect student data and to navigate ethical gray areas in their practice. It appears in the part called "Using AI responsibly," which includes practice in responsible data handling. The framework's other two competencies are Description and Discernment.